**Does the `description` on a specialist agent matter in Claude Managed Agents, or is it just a label for me?**

It matters, because the coordinator (the delegating agent in a multiagent session, beta) picks whom to spawn from each roster entry's name and description. Cover three things: what the specialist does, what inputs to hand it, and what it reports back.

This value, passed to `client.beta.agents.create` in the Python SDK, describes a concurrency reviewer:

```python
description="Read-only reviewer for race conditions, deadlocks, lost updates, and retry/idempotency bugs. Give it the changed file paths and the invariants that must hold; it reports findings with file:line evidence. Spawn several on the same change for independent reviews.",
```

It names the job, asks for paths and invariants, promises file:line evidence, and tells the coordinator that several reviewers can take the same change independently.